`ad-manager` is a skill in Anthropic's Small Business plugin that connects natively to TikTok Ads. Other ad platforms are reached through a Zapier connection made with the plugin's `build-connector` skill, and Canva is an optional connector. When no connector is available, `ad-manager` works from CSV performance exports, a fallback that the plugin's connector map describes as "the common path today."